**Is the version header mandatory when fetching a Workspace member?**

A colleague told me that my call to the Claude API's Get Workspace Member endpoint has to include a version header. I've integrated plenty of APIs and want to know whether this one is really required, and what value to use.

**Answer:** For Get Workspace Member (`GET /v1/organizations/workspaces/{workspace_id}/members/{user_id}`, a beta organization endpoint of the Claude API), the `anthropic-version` header is an optional string. The endpoint accepts it but does not mark it as required. Anthropic's example request does send it, with the value `2026-10-21`:

```bash
curl https://api.anthropic.com/v1/organizations/workspaces/$WORKSPACE_ID/members/$USER_ID \
    -H 'anthropic-version: 2026-10-21' \
    -H "Authorization: Bearer $ANTHROPIC_API_KEY"
```

To match that example, include the header exactly as written above.